Late on a Thursday, a corporate finance analyst has useful conclusions from an AI tool, but the work is not finished. She still has to retype the figures into her spreadsheet and then rebuild them as slides for her director.

One of the specialized tools in Anthropic's Financial Analysis Solution (FAS), a foundation for building financial services AI agents, targets this step. Its Native Office Integration lets agents directly manipulate Excel models and generate PowerPoint presentations. Anthropic says this eliminates manual data transfer between AI insights and deliverables. In the analyst's case, an agent built on FAS could work in the Excel model itself and produce the PowerPoint deck, so the retyping from an AI answer into a workbook and then into slides is no longer her job.